Overlapping time windows per worker are the sign that a real run of the anthropics/healthcare contracts skill was parallel; windows where each one starts as the previous ends signal that it was not. The windows come from `sql "SELECT worker, min(created_at), max(created_at) FROM findings WHERE run_id='<id>' GROUP BY worker"`. In that skill, plain Agent calls issued in parallel within a single message, 10-wide per `getMaxToolUseConcurrency`, launch the reader agents, whose role is confined to the rescue pass and no-CLI surfaces.